Priya maintains a large monorepo and keeps her branch name and change counts in the bar at the bottom of Claude Code. Her shell script calls git every time the bar updates, and in a repository that big those calls drag.

That bar is the Claude Code status line, which runs a script she configured and shows what it prints. The script runs frequently during active sessions, and commands such as `git status` or `git diff` can be slow, especially in large repositories. The remedy is caching. The script runs the expensive commands only now and then, writes their results to a temp file, and reads that file on the runs in between. The caching example for Claude Code refreshes its git information every 5 seconds and names the temp file after the `session_id` that Claude Code passes as JSON on stdin.